The X.509 signing certificate (for SAML connections) and the client secret (for OpenID Connect connections) are Identity Provider credentials that single sign-on (SSO) in Claude and Claude Console depends on. Whenever the one in use expires or is rotated, it has to be updated in Claude or Console to keep SSO working. This holds for Team plans, Enterprise plans and Console organizations. An expired credential combined with Require SSO blocks everyone in the organization from signing in to fix it.